**Explaining a grade without leaking the answer**

*A colleague saw a failing grade on our Claude API hillclimb results page and asked why it failed. I'd like the page itself to answer that. What context belongs next to a grade?*

On a custom page built in addition to `report.html`, put two things beside each grade: what the case expects and the grader's reasoning. Two exceptions apply. If the app under test can read the flow directory, where the page and the hillclimb's files sit, leave the expected answers off the page. And for cases in the held-out test split, the judge's explanation is never embedded; link to its file instead, so the session proposing changes doesn't read it.